**Start in the Console, before touching the code**

A wedding-planning assistant wants its longest-standing venues to have renewable credentials of their own. The developer opens the authorization code first and wonders whether changing the request is enough.

The work begins in the Claude Console. These venues use Linked billing, a beta Claude Platform OAuth feature in which customers pay through their own Claude organization, and they approved only the deprecated `org:billing_attribution` scope. Someone with the Admin role opens the app's **Permissions** tab and turns on two items: `billing:attribution`, found under **Billing**, and **Offline access**.

Order matters because `auth.claude.com` answers `invalid_scope` to a request for a scope that the app lacks, and also for a few minutes after scopes change. Next, check that the app has a default workspace, then have each venue approve again with `billing:attribution offline_access`.